**Setting defaults for every memory tool of a Bedrock agent in Terraform**

When all the memory tools of a Managed Agents agent on Amazon Bedrock should share one setup, the Anthropic Terraform provider lets you write it once. You can supply a Boolean called `enabled`, an attributes object called `permission_policy`, both, or neither, since the schema requires neither one. The place for them on the `anthropic_beta_bedrock_agent` resource is `default_config`, under `tools.memory_toolset_20261030`.

```terraform
tools = [{
  memory_toolset_20261030 = {
    default_config = { enabled = true }
  }
}]
```